Onboarding that historically took a human coach 30 to 60 minutes now fits into a 10-minute guided conversation in Wondr Health's weight management program, Anthropic's customer case study reports. The compression is meant to move participants on to human coaching more efficiently, without shortening the relationship that onboarding leads into. The conversation is handled by Wonda, the Claude-powered AI coach that Wondr Health built with Blank Metal, whose first phase was built, tested, and heading into a beta rollout.